Anthropic's Claude Team plan for scientists page quotes researchers on their results, and these two quotes name no model version. One said that data harmonization projects and standards development efforts that would have taken a decade were realized in months. Another, working in medicinal chemistry, said that Claude pulls structure-activity trends out of dense SAR (structure-activity relationship) tables and reads chemistry from images into SMILES, a text notation for molecules, and reaction steps. That group built a med chem agent with Claude to flag liabilities and surface which series are worth advancing.